Validation of each message in a tool conversation, followed by a tweak to the request that comes next, is achievable in Go without giving up the Claude API SDK's tool runner, a beta helper that automates the tool use loop. Reading messages individually is a matter of stepping the runner with `All()` or `NextMessage()`. Adjusting the following request is done through the runner's public field, `Params`.